**Q: Main takeaway from the Anthropic and Material survey on AI agents?**

According to The 2026 State of AI Agents Report, the survey of over 500 technical leaders in the United States produced "a clear picture of technology in transition." Anthropic, which ran the survey with the research firm Material, described that transition in three ways. The first is a move from task automation to strategic impact. The second is a move from single-function pilots, trials confined to one part of a business, to cross-functional deployment. The third is a move from incremental efficiency to fundamental shifts in how work gets done. AI agents, as the report uses the term, reason through problems, make decisions and take action autonomously.